**I bounce between two GitHub accounts in `gh`. What happens to Claude Desktop's GitHub connection when I switch?**

You have to connect again. The GitHub CLI sign-in is available in Claude Desktop 20.10192.0 or later on third-party inference, when the local (built-in) GitHub connector's entry has no `clientId`. In that setup Claude Desktop saves two things: your answer to the **Connect with your GitHub CLI sign-in?** prompt and the name of the GitHub account. The token stays with GitHub CLI, and Claude Desktop reads it from there each time the connector starts. Should GitHub CLI later be signed in to a different account, you need to connect the GitHub connector again.